`anthropic.Anthropic()` is the starting point for a message thread in Python (`anthropic` 2.2.0 or later). Message threads are a Claude Messages API beta that stores a conversation briefly on the server. Building the helper makes no API call, and its optional `cache_control` caches each turn. The first `send` creates the thread; the second continues it and returns a reply whose `"text"` blocks contain the answer.

```python
import anthropic

client = anthropic.Anthropic()

thread = client.beta.messages.thread(
    model="claude-opus-5-6",
    max_tokens=16000,
    cache_control={"type": "ephemeral"},
    system="You help visitors at a city library.",
    unsupported_request_behavior="continue_unthreaded",
)

thread.send({"role": "user", "content": "Hello, I want to renew a book."})
reply = thread.send({"role": "user", "content": "What do you need from me?"})

for block in reply.content:
    if block.type == "text":
        print(block.text)
```